A Node.js service that drafts wedding-venue proposals streams Claude's output and wants to tolerate 15 minutes of silence. The developer raised the SDK's idle limit to 15 minutes, yet quiet streams still die at five.

Two limits are involved. In the Anthropic TypeScript SDK (`@anthropic-ai/sdk`), `streamIdleTimeout` sets how many milliseconds a started stream can go without data, with a default of 5 minutes. On Node.js, `fetch` has its own 5-minute limit, which that option doesn't change. Raise it by passing an `Agent` from undici version 7 as the `dispatcher` in `fetchOptions`:

```typescript
import Anthropic from "@anthropic-ai/sdk";
import { Agent } from "undici"; // version 7

const client = new Anthropic({
  streamIdleTimeout: 15 * 60 * 1000,
  fetchOptions: { dispatcher: new Agent({ bodyTimeout: 15 * 60 * 1000 }) }
});
```

Here `streamIdleTimeout` lifts the SDK's limit and `bodyTimeout` lifts Node's, both to 15 minutes.